**Design note: an inventory assistant on the Claude Messages API with adaptive thinking**

*Goal.* Staff ask stock questions, and the assistant answers by calling tools. We want it to reason after one tool call and before the next, and to retain that reasoning when the conversation moves to a new turn.

*Precedent.* Anthropic's thinking examples include this design at small scale. "Build an agent that thinks across tool calls" builds an inventory agent that reasons between calls and keeps its reasoning across turns, so we will use it as our starting reference.

*Tool use.* Adaptive thinking on Claude Platform works with a single tool call and also with several. A simple lookup and a question that needs multiple lookups therefore fit under the same approach.

*Request handling.* Thinking blocks are the blocks through which an application works with Claude's reasoning. When thinking is combined with tools, those blocks have to be passed back correctly, and our loop owns that job. In Anthropic's walkthrough of a Messages API tool loop, one tool call is backed by two requests and their two responses. Our logs should therefore capture both exchanges for a call, so that reviewers can check how the thinking blocks were handled. The cookbook recipe "Use thinking with tools", at https://platform.claude.com/cookbook/extended-thinking-extended-thinking-with-tool-use, covers passing them back.

*Measurement.* With adaptive thinking, the tokens that Claude's reasoning takes can be counted, and the reasoning itself can be read and streamed. We will record the count for our test questions and read the reasoning when an answer looks wrong.